"I switched off local servers, so plugins can't run anything on these laptops anymore," a lab's IT coordinator tells his colleague. That overstates what the setting does. In Claude Desktop on third-party (3P), `isLocalDevMcpEnabled` set to `false` keeps users from adding local MCP servers in Settings, and it also stops the local MCP servers in user-added plugins and in marketplace plugins.

Three limits apply. First, this holds only unless Claude Code's own managed settings take precedence over the app's restrictions. Second, Code sessions can still start the servers of plugins that the organization requires or installs automatically. Third, the setting doesn't stop these plugins' hooks or, in Code sessions, their language servers, and both also run programs on the device. The coordinator therefore can't count on this key alone to keep plugin programs off the lab's laptops.